**Defining a function an LLM can call, in Ruby**

To expose a callable function from a Ruby Model Context Protocol server, write one class per tool. Declarations at the class level, such as its name and description, say what the tool is. The work itself goes in `call`, which is a class method, for example `def call(state:, server_context: nil)` inside `class << self`. The class the tool inherits from in the Ruby MCP SDK (the `mcp` gem) is `MCP::Tool`, as in `class GetAlerts < MCP::Tool`.